**Passing the whole task along with the subtask**

A model that handles one slice of a job has better context when it also sees the overall request. For that reason the execution phase of the orchestrator-workers pattern in the Claude Cookbook sends every worker LLM the original task together with its subtask type, its subtask description and any extra context. The recipe's Python code fills a worker prompt template this way:

```python
worker_input = self._format_prompt(
    self.worker_prompt,
    original_task=task,
    task_type=task_info["type"],
    task_description=task_info["description"],
    **context,
)
```